Switching from `claude-haiku-4-5-20251001` to `claude-opus-5-6`, or from the Claude API to Claude Platform on AWS, does not change the release stage of server-side history clearing. It remains in beta for each model and on each supporting platform, and in every case it is reached through the Messages API. The capability in question, which lets a developer have old tool results or earlier thinking blocks cleared as a conversation grows, is context editing.